`result.result.message` holds the Claude message for a succeeded result of the Message Batches API in the Anthropic Python SDK. Its `content` consists of blocks, each with a `type`. A `next()` call over a generator picks the text of the first block whose type is `text`, and the second argument makes it return an empty string when no such block exists.

```python
msg = result.result.message
text = next((b.text for b in msg.content if b.type == "text"), "")
```